**We have a policy of staying on current package versions, so holding the OTLP HTTP exporter back isn't attractive. How do I run the newest one with Anthropic TypeScript SDK tracing?**

Swap out `@opentelemetry/sdk-trace-node`. That package restricts `@opentelemetry/api` to versions older than what `@opentelemetry/exporter-trace-otlp-http` requires from 0.300.0 onward, which is why the import fails with "Named export 'SeverityNumber' not found". Remove it and install these four packages in its place:

```bash
npm install @opentelemetry/api @opentelemetry/sdk-trace @opentelemetry/context-async-hooks @opentelemetry/core
```

Then set up your tracer provider, the OpenTelemetry object that creates spans and passes them to your exporter, as Anthropic SDK tracing expects. Register it before the first Claude call you want traced. The SDK uses the provider your application registers, so your SDK calls don't change.